# Monitoring notes: signals to watch on Claude Fable 5.2

An application that moves from Claude Fable 5 to Claude Fable 5.2 on the Messages API has three sets of signals to track.

**Prefix mismatches.** These matter when your code constructs the `messages` array. Claude Fable 5.2 accepts a `thinking` block only if the `system` prompt, `tools` and messages before it are unchanged. Ahead of launch, send a session to `claude-fable-5-2` using the `thinking-binding-controls-2026-08-01` beta header with `prefix_mismatch_behavior: "drop_block"`, and log `input_transformations`. Every `prefix_binding_mismatch` entry points to an edit that needs fixing.

The fix is an append-only history. Lock `system` and `tools` when the session begins, introduce later changes through `role: "system"` messages on platforms that offer mid-conversation system messages, and let the server trim context.

In production, the signal depends on the setting:

| `prefix_mismatch_behavior` | Role | What to monitor |
|---|---|---|
| `"error"` | Default | 400 errors |
| `"drop_block"` | Stopgap during repairs | `input_transformations` entries |

Dropping blocks can push output tokens up, which is why the second row is temporary.

**Refusals.** Detect `stop_reason: "refusal"` and record `stop_details.category` for each occurrence. On the Claude API and Claude Models on Google Cloud (Anthropic managed), `fallbacks: "default"` is a beta option to consider for refused requests.

**Quality, cost and latency.** Baselines taken on Claude Fable 5 need replacing. Run the effort sweep again, testing effort levels against your own evals, and record new cost and latency figures. Review inherited system prompts, skills and other instructions as well, since they were written for earlier models.